**Q: Apart from scope, burden and privilege, what else can we object to, according to the litigation-legal plugin's subpoena skill?**

The subpoena-triage skill in Anthropic's litigation-legal plugin lists four further objection grounds. Confidentiality asks whether a protective order is needed. Duplication asks whether the requester already has the material from another party. Non-possession applies when the company does not have what is being requested, and the skill says to document that with specificity. Improper service is the fourth ground, and it is checked against the service requirements of the forum's rule that the skill has Claude research at the start of the triage.